**Q: I cook a lot and keep wanting to ask Claude things with flour all over my hands. Can I just talk to it out loud?**

Yes. Claude has a feature called voice mode that turns a chat into a full spoken conversation: you say your prompt, and Claude answers aloud, so there is nothing to type or read. It is meant for moments when your hands are occupied but you still have attention to spare.

Beyond chores, people use Claude's voice mode to get briefed on the day ahead while getting ready, to learn about a new topic during a commute or workout, to think out loud when typing would slow an idea down, and to rehearse for a job interview or an important conversation.